A setup script might enable the same workload identity federation rule for the same workspace twice, for example when it is rerun. On the repeated request, the Claude API responds with the enablement that already exists for that rule and workspace. This behavior follows from the idempotency of the Add Federation Rule Workspace endpoint, `POST /v1/organizations/federation_rules/{federation_rule_id}/workspaces`.